**Q: I've run SQL databases for years and I'm starting on Aurora DSQL. Am I right that the Databases on AWS plugin for Claude has something for troubleshooting slow queries there, and not only for writing schemas?**

Yes. The Databases on AWS plugin in the Claude marketplace includes a component named `dsql`, whose description opens with "Build with Aurora DSQL." According to the listing, `dsql` covers two diagnostic tasks: diagnosing query plans and diagnosing cluster performance. Those sit beside five other tasks that the listing names, which are managing schemas, executing queries, handling migrations, loading data and developing applications. Troubleshooting at the level of a single query and at the level of the cluster are therefore both within the scope that the listing claims for `dsql`.